To give a real-estate listing assistant more reach, a developer connects it to an outside mapping service and a separate e-signature tool. The assistant runs on the Claude API under legacy zero data retention (Legacy ZDR), and the architecture diagram draws one "not stored" box around all three services.

The box should surround fewer things. Legacy ZDR is Anthropic's commitment not to store prompts or responses at rest after the API response is returned, except to comply with law or combat misuse. Data processed by third-party websites, tools, or other integrations is not covered by it. Some of those services may have similar offerings of their own, so the developer reviews the data handling practices of the mapping service and the e-signature tool individually and redraws the diagram with a separate note for each.